**Tool search appends schemas**

The tool search tool, a server-side Claude API tool that lets Claude discover tools from a large library, handles each discovery by appending the tool's schema to the request. Existing definitions are not swapped out to make room. Since the earlier part of the request is left as it was, the prompt cache is preserved while Claude keeps finding additional tools.